**If just one thing looks off, say Claude can't state the exact release date, can it still carry on under the earnings-analysis skill?**

No. In the workflow of the earnings-analysis skill, from Anthropic's anthropics/financial-services repository, any single red flag means that the wrong quarter was obtained, and Claude must stop and search again. Being unable to state the exact release date is one of them. The others are a release date more than 90 days old, relying on expectations rather than what was found by searching, not having actually seen a press release or filing confirming that the quarter exists, and using data from training without searching. The list also includes a release date from 2023 or earlier when today is 2024 or later.